A manufacturing company has 140 roles in Claude Enterprise, but a junior developer's check of one connector shows just 20 of them. She is seeing the first page. List Connector RBAC Roles, in the beta Connectors API, is paginated: `limit` sets the page size, with a default of 20, a minimum of 1 and a maximum of 100. The response's `next_page` is a string or null, and the string goes unchanged into the next request as the opaque `page` cursor.

```bash
curl "https://api.anthropic.com/v1/organizations/connectors/$CONNECTOR_ID/rbac_roles?limit=100&page=$NEXT_PAGE" \
    -H 'anthropic-version: 2026-10-21' \
    -H 'anthropic-beta: ce-connectors-2026-09-16' \
    -H "Authorization: Bearer $ANTHROPIC_API_KEY"
```

The first request omits `page`. Claude Console organizations and organizations with HIPAA readiness enabled cannot use this API.